**Worked example: from requirements to a Claude Managed Agents request**

A developer working without an SDK wants an agent on `claude-opus-5-6` in the Claude Managed Agents beta. There are three requirements: no `bash`, neither web tool, and the rest of the built-in tools left available. Each one maps to a piece of the toolset entry.

*Leaving the rest available.* The entry of type `agent_toolset_20260401` supplies the built-in toolset. Its `default_config` object holds defaults, so `"enabled": true` goes there. The developer also places `"permission_policy": { "type": "auto" }` in that object, accepting that some calls may pause for approval.

*Removing `bash`.* That takes one object in `configs`, the per-tool array, giving the tool's `name` with `"enabled": false`.

*Removing the web tools.* `web_fetch` and `web_search` count as two tools, which makes two more objects and brings the array to three. Nothing that stays on has to be listed.

With the shared headers stored in a Bash array, the full request is:

```bash
HEADERS=(
  -H "Content-Type: application/json"
  -H "x-api-key: $ANTHROPIC_API_KEY"
  -H "anthropic-version: 2026-10-21"
  -H "anthropic-beta: managed-agents-2026-04-01"
)

curl -X POST https://api.anthropic.com/v1/agents \
  "${HEADERS[@]}" \
  -d '{
    "name": "Restricted Agent",
    "model": "claude-opus-5-6",
    "tools": [
      {
        "type": "agent_toolset_20260401",
        "default_config": { "enabled": true, "permission_policy": { "type": "auto" } },
        "configs": [
          { "name": "bash", "enabled": false },
          { "name": "web_fetch", "enabled": false },
          { "name": "web_search", "enabled": false }
        ]
      }
    ]
  }'
```

If the job later needs the web, the change is to set `enabled` to true on `web_fetch`, `web_search` or both, depending on which the work calls for.